**Internal use of EFS: portal or account team?**

*Claude Platform on AWS. EFS for our engineers' own work, not for customers. Verification Portal?*

No, go to your Anthropic account team. On Claude Platform on AWS and on Claude Models on Google Cloud (Anthropic managed), a company that wants Enterprise Frontier Safeguards (EFS) for its own team's work in an internal organization contacts the account team instead of using the Verification Portal.

The mix-up is understandable, because the portal does play a part on these two platforms: an admin opens it from the Claude Console's Grants or Programs page to accept the terms when starting to offer EFS to customers. Your engineers' work in an internal organization is a different case, and the account team is the contact for it.